# Agents and sessions in Claude Managed Agents (PHP SDK)

Claude Managed Agents separates the definition of an agent from a run of that agent. The agent is a reusable, versioned object that carries the model, the system prompt and the tools. A session is started afterwards and points at an agent that already exists. The smallest working setup in the PHP SDK therefore has two calls, both under `$client->beta`: `agents->create()` comes first and `sessions->create()` comes second.

```php
use Anthropic\Client;
use Anthropic\Beta\Agents\BetaManagedAgentsAgentToolset20260401Params;
use Anthropic\Beta\Agents\BetaManagedAgentsAgentToolsetDefaultConfigParams;
use Anthropic\Beta\Agents\BetaManagedAgentsAutoPolicy;
use Anthropic\Beta\Agents\BetaManagedAgentsWebFetchToolConfigParams;
use Anthropic\Beta\Agents\BetaManagedAgentsWebSearchToolConfigParams;

$client = new Client();

$agent = $client->beta->agents->create(
    name: 'Coding Assistant',
    model: 'claude-opus-5-6',
    system: 'You are a helpful coding assistant.',
    tools: [
        BetaManagedAgentsAgentToolset20260401Params::with(
            defaultConfig: BetaManagedAgentsAgentToolsetDefaultConfigParams::with(
                permissionPolicy: BetaManagedAgentsAutoPolicy::with(),
            ),
            configs: [
                BetaManagedAgentsWebFetchToolConfigParams::with(enabled: false),
                BetaManagedAgentsWebSearchToolConfigParams::with(enabled: false),
            ],
        ),
    ],
);

// $environment comes from $client->beta->environments->create(...)
$session = $client->beta->sessions->create(
    agent: ['type' => 'agent', 'id' => $agent->id, 'version' => $agent->version],
    environmentID: $environment->id,
    asyncTools: ['type' => 'enabled'],
    title: 'Quickstart session',
);
echo "Session ID: {$session->id}\n";
```

This code needs PHP SDK 1.0.0 or later, because earlier versions require a `type:` argument on most `::with()` calls.

The agent is described with named arguments: `name`, `model`, `system` and `tools`. What comes back exposes `id` and `version`, and the session's `agent` argument uses both of them next to `'type' => 'agent'`. The session also receives the environment ID, the `asyncTools` setting and a title, and its own identifier is available as `$session->id`.

The version number matters because each version of an agent is immutable. An update that changes the agent leaves the existing version as it was and produces a new one.